brand-voice is one of the skills included in the Agility CMS plugin for Claude. It writes new copy, or reviews existing copy, so that the text matches an organization's brand voice and guidelines. The kinds of copy named in its description are website copy, articles, headlines, calls to action, meta descriptions, emails and social posts.